For a financial model delivered as a file, whether discounted cash flow (DCF), leveraged buyout (LBO), 3-statement or comps, Anthropic provides a Claude Managed Agent template in the financial-analysis vertical of `anthropics/financial-services`. The request is the steering event `Build <dcf|lbo|3-stmt> for <ticker>, assumptions: {...}`, where the first slot takes `dcf`, `lbo` or `3-stmt`. Of its three worker subagents, data-puller and auditor lack the `Write` tool, and the middle worker, builder, has it. The template is `model-builder`.